**If I script a full audit with the Claude Tag API, can I treat the output as the complete picture?**

No. The Claude Tag API (beta, for Claude Enterprise organizations only) reports how Claude is configured in Slack, but an audit built on it alone has blind spots. It can miss some attachments of Claude Tag Bundles, which are named sets of access such as connectors and repositories. It also omits some Bundles, some channels and some Enterprise Grid workspaces. In channels shared across Grid workspaces, Claude's real behavior can differ from what the API returns.

Add a manual pass in claude.ai. That pass is where you find Bundles attached to something other than a channel or workspace, and Grid workspaces that aren't set up.